Samir's data team at a retailer uses Claude through the Anthropic-managed offering on Google Cloud. He wants to look at the request that pulls jobs for their self-hosted sandbox environment, and he cannot work out where his project and workspace should be specified.

On Google Cloud (Anthropic managed), both belong in the URL of the beta Poll for Work endpoint, and a gcloud access token serves as the bearer credential:

```bash
curl https://claude.googleapis.com/v1/projects/$ANTHROPIC_GOOGLE_CLOUD_PROJECT/locations/global/workspaces/$ANTHROPIC_GOOGLE_CLOUD_WORKSPACE_ID/invoke/v1/environments/$ENVIRONMENT_ID/work/poll \
    -H 'anthropic-version: 2026-10-21' \
    -H 'anthropic-beta: managed-agents-2026-04-01' \
    -H "Authorization: Bearer $(gcloud auth application-default print-access-token)"
```

The path names the project, the `global` location and the workspace, and after `invoke` it continues with `/v1/environments/$ENVIRONMENT_ID/work/poll`. The token comes from `gcloud auth application-default print-access-token`. Samir is not required to run this himself, since the SDKs and CLI include a pre-built environment worker that calls the endpoint automatically.